**Giving a commerce agent its own mapped exceptions**

To have a custom backend exception mapped for the model in the anthropics/commerce-agents packages, an executor subclass (or a port) handles it in `domain_error` and is handed over through the `executor_class=` argument. Three places accept that argument: the agent, the SDK toolset, and `build_server`. Two cases need no custom work. When the system is on but the store does not serve a single item or seller, the exception is `NotOffered`, mapped by `ShoppingToolExecutor`. On the merchant side, `MerchantToolExecutor` already maps `ChangeNotApplicable`.

```
NotOffered            shopping_agent/backend.py
ChangeNotApplicable   merchant_agent/changes.py
```